**"You haven't been added to your organization yet" in Claude Code**

The message "You haven't been added to your organization yet" calls for two checks by the administrator when a Claude Code developer reports it. First, the administrator confirms that the developer was added in the way the organization's provisioning mode requires. Second, the administrator confirms that a seat is available for that developer.